Five kinds of Google Ads campaign, namely Search, Performance Max, Demand Gen, YouTube and Display, can be created and managed through Adspirer by a single skill in the Adspirer Search Ads plugin for Claude. Work on keywords, search terms, quality score, bid strategies or sitelinks in Google Ads also falls to it. The skill's name is `adspirer-search-google-ads`.